The background to any deal at a publishing house is scattered. Signed agreements live in one system, negotiation chatter lives in a messaging app, and deadlines live on a task board. An IT administrator supporting the legal department is asked whether their new assistant can draw on those places.

The Legal plugin for Claude allows this. Users can connect their document management, chat and project tracking tools via MCP, the connection method that the plugin's listing names for outside tools. The stated purpose is richer context for the plugin's work, which includes contract review, NDA (non-disclosure agreement) triage and legal briefings.

The administrator's three systems match the three categories, so each is a candidate for an MCP connection. Connecting tools is distinct from configuring the playbook, which happens in a local settings file. Licensed attorneys should review all outputs with or without connections.